**Keeping hallucinated rules out of the engine**

A compiled rule that points at a nonexistent field must be stopped before it affects a moderation verdict. The Claude Cookbook content moderation guide stops it with a static check: each ruleset Claude produces passes through `validate_document`, and whatever the checker reports is returned to Claude in a turn that asks for those fixes and nothing else. The corrected output is then validated again. This validate-and-fix cycle is the repair loop inside the guide's Python function `pipeline.compile_policies`.